Priya is three weeks into her second year of law school and has just installed Anthropic's law-student plugin from the claude-for-legal repository. She wants to know which facts about her program to have ready before setup begins.

Setup is the skill `/law-student:cold-start-interview`, an interview that builds a profile of the student. Its Part 1, titled "Where you are", takes about one minute and covers four things:

- her year, chosen from 1L, 2L, 3L or LLM
- her school type, given as T1, T2, T3 or T4
- each class this semester, with its name, its exam format and how far she is in the syllabus
- her bar jurisdiction and target date, if she knows them

The bar item applies only if known, so Priya can continue without a settled date. The plugin's other skills plan and calibrate her study from these answers.